To reach a first answer with the Windsor.ai for Finance plugin in Claude, the setup steps include a sign-in to the Windsor.ai finance MCP server and a connection to a service: Stripe, QuickBooks, PayPal, Xero, Chargebee or Braintree. Making that connection, or restoring it, and getting the user to that first result is the job of the skill `finance-get-started`.